**`<!-- mcp-name: ... -->` does not work for Cargo**

The hidden-comment form `<!-- mcp-name: ... -->` satisfies MCP Registry ownership verification for PyPI and NuGet packages, whose README rendering preserves HTML comments. It fails for Cargo (Rust) packages. crates.io removes HTML comments while converting markdown to HTML, so the token never reaches the rendered page that the registry's validator inspects. Cargo authors must write the token as visible markdown text. The MCP Registry is currently in preview. A form that works:

```markdown
- MCP Registry name: `mcp-name: io.github.username/widget-mcp`
```